**Worked example: a non-lawyer reaches the end of a worker classification**

An HR business partner uses the employment-legal plugin from Anthropic's claude-for-legal repository and runs its `worker-classification` skill, which tests a proposed working arrangement against the applicable classification tests:

```
/employment-legal:worker-classification
We want to bring on a data scientist for 6 months, working out of our
SF office, using our tools, embedded in our analytics team.
```

Once the tests are scored, the skill has Claude pause before any final "Proceed as IC / employee / agency / vendor" recommendation (IC means independent contractor). Claude reads `## Who's using this` in `~/.claude/plugins/config/claude-for-legal/employment-legal/CLAUDE.md`. In this example the Role there is Non-lawyer, so the skill has Claude ask whether an attorney has reviewed the classification call.

Suppose the partner says no. The skill bars a final "IC viable" or "use this classification" output, since only an explicit yes gets past the gate, but a marked-DRAFT analysis for attorney review is allowed. Claude also supplies a brief to take to an attorney, covering the arrangement as described, the jurisdiction and tests applied, test-by-test results with cites and currency, the 🔴 / 🟡 / ✅ gap analysis with weak prongs called out, open questions, what could go wrong, and what to ask. The suggested questions are whether IC status is viable here, whether restructuring through an agency or vendor would remove the risk, and which contract terms are needed to support the classification.

If the partner has no attorney yet, the skill points to the professional regulator for a referral service. In the US that is the state bar; elsewhere it names the SRA or Bar Standards Board in England & Wales, the Law Society in Scotland, Northern Ireland, Ireland, Canada or Australia, or the jurisdiction's equivalent.